# Worked example: pricing with gaps in Claude for Manufacturing

Suppose a plant using the Claude for Manufacturing plugin has a placeholder labor rate, meaning a best guess it recorded at onboarding with its assumption. It has no burden (overhead) rate and no downtime cost per hour in either route, the environment variables or the plant's rates file. The plugin's `secret-config.md` rules play out as follows.

**An estimator asks `quote-build` for a quote.** The labor placeholder is a valid rate, so lines that need it are priced. Each affected line and the cost sheet carry the label "placeholder rate — not confirmed", and labor stays on the gaps list by name. Any line that needs the burden rate is blocked. The skill names the burden rate, gives both ways to set it (a step 10 update of the `onboarding` skill, or `MFG_BURDEN_RATE`), says which lines are blocked and quotes everything the rate does not touch.

**The estimator types a burden figure and asks to use it for this quote only.** The skill does not use it and does not repeat it. It replies that the rate is not on file and offers the step 10 update, which would record the figure with a name and a date and apply it to all later quotes. The stated reason is that a number used ad hoc is nobody's recorded number and would be absent from the next quote.

**The morning report runs.** With downtime cost per hour unset, `daily-production-report` prices scrap only and says plainly that downtime is unpriced.

**A manager opens the setup summary.** The labor placeholder may appear there, and also in the readable config and the gaps list, because a placeholder is not treated as a sensitive value. When the real labor rate arrives it becomes confirmed, or set in environment, and leaves the gaps list.